A business reporter reads a Salesforce executive's favorable remarks about Anthropic's security work and wants to know how the two companies are connected before quoting him. Anthropic's interview with Meir Amiel, Salesforce's President and Chief Trust and Infrastructure Officer, published on claude.com on December 18, 2026, names two ties.

The first is a working relationship. According to the article, the security teams of Salesforce and Anthropic had worked closely together on new security and privacy capabilities, and those capabilities were intended to make frontier AI more practical for enterprise use. The second is financial, and the article discloses it in its last line: "Salesforce Ventures is an investor in Anthropic." The reporter can attribute Amiel's remarks accurately by stating both facts beside the quotation: his company collaborated on the work he describes, and Salesforce Ventures has invested in Anthropic.